Pick ten cases from an eval built for a Claude API application, work out the expected answer to each one independently, and compare the results with the stored answers. Disagreements suggest that the answer key is faulty, and a faulty key limits the top score no matter which model is tested. Well-known benchmarks deserve the same treatment, because meaningful mistakes in their keys are routine. This exercise is the audit check titled "Ground-truth labels are correct".